Internal tags such as `<thinking>`, along with tool calls written as text, can appear in Claude Opus 5 output on the Claude API when thinking is off. The first fix is adaptive thinking (omit `thinking`, or send `{"type": "adaptive"}`) at a lower effort level. Where thinking has to stay off, remove any instruction in the prompt that tells the model not to think, because such wording makes the tags more likely. Claude Sonnet 5.5 with `"between_tools"` needs the same prompt cleanup.